Status 400 on `POST /v1/organizations/users/{user_id}/sign_out` (Admin API member sign-out, beta, Claude Enterprise) has four causes:

- The member is the primary owner: `cannot_sign_out_primary_owner`.
- The endpoint isn't available to the organization: `organization_not_enrolled_in_beta`.
- The request omits the `anthropic-beta` value, `admin-user-sign-out-2026-10-08`, which the error message names.
- The `id` in the path doesn't start with `user_`.

An ID that matches no member of the organization is handled differently and returns 404.